**GitLab token redaction and `glab` protection in Claude Code**

Secret redaction in Claude Code gained coverage for GitLab token families in version 2.1.232 (August 13, 2026). The prefixes added were `glrt-`, `gloas-`, `glptt-`, `glagent-`, `glimt-`, `glsoat-`, `glcbt-`, `glft-` and `glffct-`. Routable `glpat-` and `gldt-` tokens began to be fully redacted. The config store of the `glab` CLI also received the same sandbox and credential-path protection that `gh` has.